**Q: Claude Desktop won't open my SSH remote session and shows "Ask your IT team to fix the configured SSH program". I'm the IT team. Where do I start?**

Select **View details** on the card, which gives you the path of the SSH program involved. Compare it with your `sshClientPath` setting, the one that names the SSH program for Claude Desktop. A cause to check on any platform is that the program named there is missing, can't be run, or is too old.

On Windows there is a further check. A Git for Windows client has its own conditions to meet, and so does a client installed per user. If the program that `sshClientPath` names doesn't meet the conditions for its type, this card appears. Earlier versions of Claude Desktop can word the message differently.